**Q: How do I drop a parameter for just one backup model in Claude's refusal fallback list? Omitting it didn't work.**

**A:** Set it to `null`. In the client-side refusal fallback middleware (beta), an omitted field keeps the request's value, a field with a value replaces it, and `null` removes it. `output_config` follows those three rules for each subfield. This entry removes `speed`:

```json
{"model": "claude-opus-5", "speed": null}
```

The removal affects that entry alone. Every retry starts from your original request and applies a single entry, so entries never build on each other, and a later entry needs its own `null`. On streaming requests, TypeScript, C#, Java and Ruby apply only the `model` and `speed` entry fields.